# Design note: the five outcomes for a channel message in Claude Tag

**Respond automatically** is the default option of a channel's **How Claude participates** setting. With it selected, Claude Tag reads the top-level messages and the thread replies of a channel it belongs to, even when nobody tagged it. It can also stop reading the channel. Three inputs shape its choice for each message: recent messages in the channel, the channel's memory, and instructions set by an admin or remembered at a member's request.

The choice is one of five actions.

**Nothing.** Silence is the usual result, most of all in a channel where no one has told Claude which kinds of messages to answer.

**An offer to help.** If a thread leaves a concrete next step that Claude could take for someone, Claude may offer in that thread to take it. The offer is a one-line reply visible to all, or a private suggestion that only that person sees.

**A short reply.** Claude may answer in a thread under the message when two conditions hold: it already has the answer from the channel's history or its memory, and the answer fits in one message. Such replies show the plain name **Claude**.

**A working session.** Messages that need investigation, tools, or a longer exchange are handled in a working session in the message's thread. For an untagged message, someone in the channel must first have told Claude to pick up that kind of work.

**A hand-off.** A message that adds to work Claude is already doing in another thread is passed to that working session. Claude posts nothing in the channel at that moment and reports any changes in the thread where the work is happening.